The Claude for commerce merchant agent, which supports the people running a store, has no direct path to applying a write. A listing update, price change, inventory action, promotion, or campaign that it proposes becomes a staged change carrying a server-generated ID, and the operator sees it as a preview card. The change takes effect only once a person approves it outside the conversation. Approval typed into the chat approves nothing. Claude for commerce is an open-source blueprint for commerce agents on Claude.